The clinical-trial-forecast report style guide, part of an Anthropic skill that runs in Claude Science, fixes formatting as follows. Report parts are level-2 headings, and each trial or stage subsection is level 3. Labels inside a block are bold run-in text, not headings. Bullet lists have one full sentence per item, each on its own line, because lists render only that way. The stated goal is a short, skimmable report, sometimes read on a phone, where "a specialist can read a section in ten minutes and trust every number."